**After how many failed attempts does the client quit?**

*Ops person here. If 5xx errors drag on for an hour, when does Anthropic's Python reference loop for Claude Managed Agents (beta) give up?*

It doesn't: its own retries have no cap. For 408, 409, 429 or any 5xx, a failed `sessions.events.send` repeats every 10 seconds, and a failed event stream reconnects after 1 second. An `APIError` with no `status_code` gets the same treatment, because it counts as 500:

```python
status = getattr(error, "status_code", None) or 500
```

All of this sits on top of the SDK's own retries, configured when the client is built:

```python
sessions = AsyncAnthropic(max_retries=10).beta.sessions
```

That `10` applies to the SDK's attempts, and the loop's `while True` keeps going beyond them. The loop needs Python 3.11+ and `anthropic` 2.19.0+.